**Q: Am I right that the Nevis connector has separate tools for creating comments on notes and on tasks, but only one update tool and one delete tool for comments?**

Yes. The Nevis MCP connector, the integration for working with the Nevis wealth management platform from Claude, lists four comment tools. Creation is split by record type, with nevis_create_note_comment for notes and nevis_create_task_comment for tasks. The other two are nevis_update_comment and nevis_delete_comment, and neither name mentions notes or tasks. The tool list has no note-specific or task-specific version of the update or delete tool, so those four names are the full set with "comment" in them.